**First check for a hook that never runs**

*New to Claude Code. I configured a hook and nothing ever happens. Where do I even start looking?*

Start with the hooks browser. Type `/hooks` at the Claude Code prompt and confirm that your hook appears, and that it sits under the event you intended. An event is the point in Claude Code's lifecycle at which a hook runs, such as `PreToolUse` (before a tool executes) or `PostToolUse` (after).

The first step differs for a hook defined in managed settings. For that kind of hook, check that the policy is in force instead of relying on the `/hooks` list.